Claude Tag's procedure for switching Claude off in unapproved Slack channels runs once. Because it turns Claude off in channels that are in use, enable the approved channels first.

1. An organization owner turns off Claude Tag read-only mode if it is on.
2. The owner turns off the default, **Enable Claude Tag in Slack**.
3. The owner turns on read-only mode, so people can't turn Claude on by hand.
4. Audit every channel and workspace, clearing `enabled` on each workspace and unapproved channel that stores `true`.

Step 4 uses the Claude Tag API (beta, Claude Enterprise organizations only).